# Reading a Claude Code settings file for an LLM gateway

Claude Code can store its gateway options in a settings file so that they needn't be exported in each shell. An LLM gateway is an organization's proxy between Claude Code and the model provider. This `~/.claude/settings.json`, for a Bash or Zsh user, combines three options:

```json
{
  "apiKeyHelper": "~/bin/get-gateway-key.sh",
  "env": {
    "ANTHROPIC_CUSTOM_HEADERS": "X-Org-Route: prod\nX-Tenant: example",
    "CLAUDE_CODE_ENABLE_GATEWAY_MODEL_DISCOVERY": "1"
  }
}
```

The `apiKeyHelper` key holds the path of an executable script that prints the gateway credential. A typical script contains a `#!/bin/bash` line followed by a vault read, such as `vault kv get -field=api_key secret/llm-gateway/claude-code`.

Inside the `env` block, `ANTHROPIC_CUSTOM_HEADERS` lists two headers that the gateway uses for routing and tenant tagging. The `\n` divides the pairs, since a JSON string cannot run over several lines. Header names of this routing and tenant kind need approval. If they were supplied by a project settings file, Claude Code would apply them according to its rules for when `env` values are applied.

The last entry is the saved form of the shell setting `CLAUDE_CODE_ENABLE_GATEWAY_MODEL_DISCOVERY=1`, which makes the gateway's models selectable with `/model`. At startup Claude Code requests the gateway's model list and keeps the IDs that include `claude` or `anthropic`. Two limits apply. A `modelPicker` lineup that replaces the built-in options prevents those additions, and a model named without either string must be set up as a custom model option.